While screening patients for a study, a trial coordinator needs to separate conditions people have today from ones that resolved years ago and ones a doctor is merely watching for. A keyword search treats all three alike.

In the clinical-note-extract skill from Anthropic's anthropics/healthcare repository, this distinction belongs to `temporality`, one of three independent assertion axes recorded for each finding. Its default value is `current`. A past or resolved finding, signalled by wording such as "history of", "prior" or "s/p", becomes `historical`. A finding that is conditional, anticipated, monitored for, the target of prophylaxis, or being ruled out becomes `hypothetical`. So "History of DVT in 2018." is `historical`, and "Rule out PE." is `hypothetical`. The other two axes, `presence` and `experiencer`, are set separately and record whether the finding is affirmed and who has it.